A week has passed since a mechanical contractor emailed a prospect, with no answer. He is about to send a quick nudge asking for her thoughts.

The outreach-composer skill in Anthropic's Small Business plugin lists this among its gotchas. A line like "Just bumping this to the top of your inbox" tells the recipient that the sender has nothing to add but wants attention anyway. According to the skill, such messages convert poorly and cost goodwill. Its rule: "Every touch earns its place or it does not go."

A follow-up can earn its place by adding something new, such as a relevant result left out of the first message. The skill's good example:

```
Subject: Re: Kellogg Street
Hi Dana — one thing I should've mentioned. Corwin & Bay went from 9 separate
contracts to 1 last year, came out 14% cheaper. Same setup as yours.
Thanks, Ray
```